Before a slow month, Gabriel, the owner of a small coffee roastery on Shopify, weighs four choices. He could take a percentage off, ship free above a certain order size, sell bags together as a set, or leave prices alone. He wants to know which choice leaves him more money.

The shopify-discount-profit-calculator skill does this arithmetic. Part of the Shopify Sales & CRO Skills - Automations.app plugin in the Claude marketplace, it calculates break-even conversion and contribution profit for Shopify offers. Break-even conversion is the buying rate at which an offer pays for itself, and contribution profit is revenue left after variable costs.

The offers it handles match Gabriel's options: percentage coupons, free shipping thresholds, bundles or no offer. It compares expected orders across them. It also checks discount stacking, where more than one discount applies to the same order.